`/research` is the slash command in Anthropic's Customer Support plugin for multi-source research on a customer question or topic. It synthesizes information from several sources and applies confidence scoring. The plugin's README gives an illustrative example:

```
/research Does our platform support SSO with Okta?
```

In that example the command searches docs, the knowledge base, previous conversations and web sources, then produces an answer with a confidence level and source attribution.